Every target platform needs its own build of a native Python extension when that extension is shipped inside an MCPB, the one-file package that bundles a local MCP server with its runtime. Numpy is the example named. Because of that per-platform work, steering clear of native dependencies where one can is the recommendation of build-mcpb, the packaging skill in the mcp-server-dev plugin.